**I only know my user's country. Is a partial location OK for Claude web search?**

*No city, no time zone. Do I have to fill in every field?*

A partial location is fine. The web search tool's `user_location` parameter localizes search results to where a user is. It needs `type` set to `approximate`, plus at least one of `city`, `region` (the region or state), `country` or `timezone`. A country alone meets that requirement:

```json
"user_location": {"type": "approximate", "country": "US"}
```

When you know more, supply more. A complete object looks like this:

```json
"user_location": {
  "type": "approximate",
  "city": "San Francisco",
  "region": "California",
  "country": "US",
  "timezone": "America/Los_Angeles"
}
```

In the Messages API, the object goes on the `web_search` tool entry. The `type` field has no other permitted value, and `type` on its own isn't enough.